**An error showed in Claude's first console read and was missing from the next one. So the bug went away?**

The earlier line is missing because it was already delivered. In the Claude API's browser use tool (`browser_toolset_20260801`), the optional `read_console` and `read_network` members return only what has accumulated since the previous read of that tab, so the second read covers just the interval after the first. Coverage has a starting point as well: entries exist only from the moment your browser automation attached to the tab. Activity before that moment isn't included, which means an empty result on a tab that was already open doesn't show that it had no traffic.